# Worked example: three tries to register one bucket

Dana is scripting customer-owned storage on Google Cloud Storage for Enterprise Frontier Safeguards (beta). Her goal is an External Storage, Anthropic's record of the bucket, created through the Admin API with the Python SDK.

**Before sending.** Her draft name, `acme_google_retention`, breaks two rules: underscores aren't among the permitted lowercase letters, digits and hyphens, and `google` is forbidden anywhere in the name. Names also need 3 to 63 characters, a letter or digit first and last, and no leading `goog`. She picks `acme-claude-retention`, a name that no bucket has yet, since the Terraform file will create the bucket.

**First try.** The request fails, and `error.details.error_code` reads `unsupported_region`. The remedy is `us-east5` or another region from **Connect storage** in the Claude Console. Had the code been `provider_not_allowed`, no edit would have helped: it means that customer-owned storage on Google Cloud Storage isn't available for the organization, and she would contact the Anthropic account team.

**Second try.**

```python
client = anthropic.Anthropic()

storage = client.beta.organization.external_storage.create(
    display_name="Claude retention",
    provider_config={
        "type": "gcp",
        "project_number": "123456789012",
        "bucket_name": "acme-claude-retention",
        "region": "us-east5",
    },
)

print(f"id: {storage.id}")
print(f"status: {storage.status.type}")
```

This succeeds. The response has `type` `external_storage`, the `id` `estrg_01SDCCSbTxrXDpWc1phhtcfK`, a `status.type` of `pending_configuration`, and a null `setup_template_version`. Later steps need the `id`.

**Third try.** Dana closes her terminal without copying the `id` and runs the script again. This time the code is `storage_already_registered`, because her organization has already registered that bucket. She calls `GET /v1/organizations/external_storage`, finds the External Storage for `acme-claude-retention`, and carries on with its `id`.